**Python SDK, Managed Agents: shortest way to start a session that can log in to my MCP server?**

Call `client.beta.sessions.create` with three things: the agent's ID, the environment's ID, and a list of vault IDs.

```python
session = client.beta.sessions.create(
    agent=agent.id,
    environment_id=environment.id,
    vault_ids=[vault.id],
)
```

Here `agent` is an agent that already declares the Model Context Protocol (MCP) server, `environment` is the environment for the session, and `vault` is a previously registered collection of credentials. Watch the argument names: the agent ID goes in `agent`, the environment ID goes in `environment_id`, and `vault_ids` takes a list even for a single vault. Claude Managed Agents is in beta, under the beta header `managed-agents-2026-04-01`.